A chat tool at a translation bureau has a send button and a stop button, both written by Annika. She wonders whether pressing stop will spin up a working environment for no reason, and whether a message needs resending after a startup problem.

Both buttons call Send Events in Anthropic's beta API:

```http
POST /anthropic/v1/sessions/{session_id}/events
```

The request tries to start the session's sandbox if none is running, unless it holds only `user.interrupt` events. A stop button that sends nothing else makes no such attempt.

Annika's sessions have an `s3_mount` resource. In a session with an `s3_mount` or `s3_object` resource, Send Events does not wait for the sandbox, and the request still succeeds if the sandbox does not start. Messages that the session accepted are kept, so her tool must not send them again.